Consistency with J.Crew's styling point of view comes from the origin of the looks, according to Anthropic's article of November 12, 2026. J.Crew stylists created them for the brand's catalog shoots, each recommendation begins from them, and customers view them as photos of the full outfit. This is how recommendations work in Style Advisor, the Claude-based AI stylist on JCrew.com.